**Q: I've got one step that has to be repeated over a long list of items. Can Claude Managed Agents spread that over several agents?**

Use dynamic workflows, the feature for jobs that involve more than one agent or many pieces. Repeating a step across many items fits, as do reviewing hundreds of documents and cross-checking many sources. Add this to the agent config:

```
multiagent: {type: "multiagent_20261001", workflows: {type: "enabled"}}
```

Two more things go with it. The system prompt needs a line stating which kinds of tasks call for a workflow run. The session needs a budget, since every agent in a run uses tokens. The budget amount is expressed in cents, so "500" means $5.